**Purpose-built stores: a suggested layout**

Purpose-built stores are small Claude Managed Agents memory stores (beta), each scoped to one job. The recommended split is one store for each user, one for shared domain knowledge, and one for project-specific context. This layout is preferred to a single large general-purpose store because the 10,000-memory limit is counted per store. With content divided by scope, it is less likely that any one store fills up and begins rejecting new memories.